**Do I need to write my own `next_page` loop in Python to walk the whole organization plugin catalog?**

No, the Python SDK pages for you. This lists the plugins in your Claude Enterprise organization's own marketplaces through the Plugins API, newest first:

```python
import anthropic

client = anthropic.Anthropic()

plugins = client.organization.plugins.list(owner_type="organization", limit=20)

for plugin in plugins:
    print(f"{plugin.id}: {plugin.name}")
```

The `for` loop fetches more pages as needed, which makes `limit=20` the page size and not a cap on the total. Passing `owner_type="organization"` selects plugins in marketplaces the organization owns. Put an Enterprise Admin API key with a read scope such as `read:plugins` in the `ANTHROPIC_API_KEY` environment variable. The SDK sends the `anthropic-version` header itself.